Jeff Rubin, Syracuse University's Chief Digital Officer, began the work of using Claude well in his own classroom by building a practice exam made of multiple-choice questions. Students who used it scored only marginally above average, Anthropic's case study reports. Rubin consulted experts at Syracuse's School of Education, who told him that multiple choice wasn't testing recall. Students were clicking through the answers without engaging with the material.